An asset-management panel for a design agency occasionally shows a memory store as "archived" after someone has deleted it. The panel simply applies whichever notification came in last.

Arrival order is not reliable for Claude Managed Agents webhooks (beta). Events may be delivered in a different sequence from the one in which they occurred. A `.deleted` event can land before the `.archived` event for the same resource, which explains the panel's bug. Likewise, `session.status_idled` might arrive ahead of `session.outcome_evaluation_ended` even when the outcome was produced first.

The fix is to treat an event as a prompt to look, then set application state from the resource fetched by its `data.id`. For `.deleted` events there is no object left to fetch, so the panel should regard that event as final and keep a late `.archived` event from overwriting it.